`client.messages.create` in the Python SDK for the Claude API enables web search when its `tools` list holds a web search definition. The call below uses the basic version, `web_search_20250305`, with `claude-opus-5-6`. On the tool, `type` and `name` are all that is needed. The `max_uses` value is optional and here caps the turn at five searches.

```python
client = anthropic.Anthropic()

response = client.messages.create(
    model="claude-opus-5-6",
    max_tokens=4096,
    messages=[{"role": "user", "content": "What's the weather in NYC?"}],
    tools=[{"type": "web_search_20250305", "name": "web_search", "max_uses": 5}],
)
print(response)
```